Project knowledge in a private Claude project can hold Google Drive files, and each such file is available to Claude in every chat in that project. The file's content refreshes from Drive periodically when the user opens the project. A Drive file added directly to a chat behaves differently: it remains the copy that was made when the user picked it, and later edits in Drive aren't in that copy.